The owner of a small moving company is about to have Claude work through timesheets and employee records, and she asks which personal details of her movers will show up in the results.

The plan-payroll skill in Anthropic's Small Business plugin names four kinds of data that Claude must not reproduce: anyone's SSN, date of birth, home address or bank number. The rule applies anywhere in the chain's outputs. That chain runs from the cash forecast through the overdue-invoice reminders to the run sheet and the final recap. The skill points to the plugin's shared file `shared/personal-data.md` for this rule.

Her run sheet still goes person by person, with each anomaly flagged against the worker it belongs to, along with totals and the cash needed on the pay date.